**Worked example: a job search with the Indeed integration for Claude**

The Indeed integration for Claude provides two tools, meaning named functions that Claude can call during a conversation:

```
search_jobs
get_job_details
```

Consider a person who wants to look for a new position from within a Claude conversation.

First, the person finds Indeed in the Claude marketplace on claude.com, where it is listed under the summary "Search for jobs on Indeed", and uses the "Add to Claude" link to add the integration.

Next, the person asks Claude to look for openings. Searching and retrieving job listings is one of the integration's stated capabilities, and the tool whose name matches that step is `search_jobs`.

One listing looks promising, so the person asks what the role involves and what it demands of applicants. The integration gives Claude access to detailed job descriptions and requirements, and the tool whose name matches that step is `get_job_details`.

Finally, the person wants to see the posting itself. Claude can supply a direct job link, which is the third capability that the integration offers.

Across these steps, the whole tool set consists of just those two names, `search_jobs` and `get_job_details`, while the capabilities number three: finding listings, reading their details and handing over links.